Searching the autocomplete list for a conversion method, the developer of a bicycle repair chatbot comes up empty. The goal is simple: take what Claude just said through the beta Messages endpoint and put it in the next request. Assigning the response's blocks straight to the new message fails to compile.

The Anthropic C# SDK uses separate types for the two directions. Blocks that come back in a `BetaMessage` are `BetaContentBlock`, and blocks that go into a request are `BetaContentBlockParam`. A `BetaContentBlock` is not assignable to a `BetaContentBlockParam`, and C# has no `.ToParam()` method to convert one to the other.

What works is constructing each request block from the response block's JSON, an approach that also keeps thinking and compaction blocks intact. With `resp` as the `BetaMessage`:

```csharp
using System.Linq;
using Anthropic.Models.Beta.Messages;

var blocks = resp.Content
    .Select(b => new BetaContentBlockParam(b.Json))
    .ToList();
```